Numbering repetitions by hand is unnecessary in a hillclimb eval report (claude-api skill, state schema v2) when array order already matches. In the list below, the first entry is repetition 0 and the second is repetition 1, because the index is 0-based and falls back to array position:

```json
[
  { "scores": { "accuracy": 1 } },
  { "scores": { "accuracy": 0 } }
]
```

Each entry pairs metric ids with numeric values under `scores`. The entries are `RepResult` objects, and the optional field for setting the index explicitly is `rep`.